**Removing an RBAC group from an organization in Go**

Getting rid of a role-based access control (RBAC) group takes an HTTP DELETE on /v1/organizations/rbac_groups/{rbac_group_id}. The Anthropic Go SDK needs only the context and the group's ID as a string for this, with no request struct, and it gives back a `*anthropic.BetaDeletedRBACGroup` and an `error`. The beta method to call is `client.Beta.Organization.RBACGroups.Delete`.

```go
// groupID is a string holding the RBAC group's ID
deleted, err := client.Beta.Organization.RBACGroups.Delete(ctx, groupID)
if err != nil {
	return err
}
```